`midi-arrangement-megascenes` is one of the components included in Music Generator, a chord arranger plugin in the Claude marketplace. Its description reads: "Use when the person wants an instrumental arrangement of supplied MIDI notes: create the finished file with MegaScenes and give them its file link." The description sets a condition, a request to arrange MIDI notes the person has supplied, and then directs Claude to take two steps: producing the file with MegaScenes and handing over the link to it.